A pre-release suffix, as in `^2.0.0-0`, opts a Claude Code plugin dependency's version range in to pre-release versions. Without such a suffix, a range doesn't match pre-release versions such as `2.0.0-beta.1`. The plugin's author adds the suffix to the `version` field of the dependency's entry in the `dependencies` array of `.claude-plugin/plugin.json`:

```json
{ "name": "secrets-vault", "version": "^2.0.0-0" }
```